**Q: The query runs and the logic seems fine, but how does `/validate-data` judge whether the results are believable?**

That is the job of the reasonableness checks in the skill's pre-delivery QA checklist. `/validate-data`, a skill in the data plugin of Anthropic's knowledge-work-plugins repository, lists five:

- **Magnitude**: numbers sit in a plausible range, revenue isn't negative, and percentages fall between 0 and 100%.
- **Trend continuity**: time series show no unexplained jumps or drops.
- **Cross-reference**: key numbers match other known sources such as dashboards, previous reports or finance data.
- **Order of magnitude**: total revenue is in the right ballpark and user counts match known figures.
- **Edge cases**: the analyst considers what happens at the boundaries, including empty segments, zero-activity periods and new entities.